Between shifts, a nurse called Dmitri starts subscribing to a paid Claude plan on his Android phone. He picks annual billing, taps the button to get the plan, and pockets the phone when a colleague calls him over. Later he asks himself whether he actually finished.

One step was still left. On Claude for Android, tapping "Get Pro plan" is not the end of signing up for the Claude Pro plan. The final step is to follow the payment instructions, which completes the in-app purchase.

That holds for both routes through Settings, which Dmitri reaches from the gear (or his initials or photo) at the bottom of the side menu. He can tap "Upgrade" on the "Want more Claude?" card, then "Pro," a billing option and "Get Pro plan." If a "Claude Pro" card appears instead, he taps its button starting with "Get Pro plan." Both finish at the payment instructions.